**Error wording decides whether a dropped beta value returns**

Whether Claude Code tries a refused beta value again after `/clear` depends on the error its LLM gateway returned. If the message began with the API's own rejection sentence, like `Unexpected value(s)`, or included a `beta_header:` token, fresh conversations on that same model also leave the value out until Claude Code exits. Otherwise only the current conversation leaves it out, and only until it ends or the prompt is rebuilt, as happens when the main conversation compacts. This rule governs `context_management` and the other `anthropic-beta` values that the retry by name covers.